On the wall of a community theater's office, a small screen lists playbill-writing jobs by ID. It has room for only a handful of lines, so walking through the whole history would be wasted effort.

The jobs are Message Batches, arrays of Claude requests submitted together, and the Claude API lists them in pages. With the Anthropic Python SDK, the developer can work directly with a single page: its items are in `.data`, and the next page cursor is in `.last_id`.

```python
from anthropic import AsyncAnthropic

client = AsyncAnthropic()


async def refresh() -> None:
    first_page = await client.messages.batches.list(limit=20)
    for batch in first_page.data:
        print(batch.id)
    print(f"next page cursor: {first_page.last_id}")
```

Non-async code makes the same call without `await`. Looping over the list call itself, rather than over `first_page.data`, would automatically fetch more pages as needed.